Anyone who wants to operate Resolume Wire by giving instructions in natural language can find a plugin for that purpose in the Claude marketplace on claude.com. Its own listing calls it "the official Resolume MCP server." The plugin appears in the marketplace under the name Resolume Wire MCP Server, and natural-language control of Wire is the capability its entry puts first.